Priya wrote a handy shell hook that she also uses in her own consulting projects. She wonders whether signing paperwork for an Anthropic repository would stop her from reusing that code for clients.

The Individual Contributor License Agreement (CLA) v2.2 for claude-code-playground answers this in its opening paragraph: "It does not change your rights to use your own Contributions for any other purpose." It also explains why the paperwork exists. Anthropic, PBC must have a signed CLA on file from each contributor in order to clarify the intellectual property license granted with contributions. The agreement describes itself as protection for the contributor as well as for Anthropic, PBC and its users. Priya's reuse rights would stay as they are, although the repository's README says it is not accepting outside contributions yet.